The MCP connector is one of five tool integrations available for Claude in Microsoft Foundry hosted on Azure, and it is the one an agent uses to call an external tool. Its scoping controls what data leaves the customer's Azure environment. How that scoping works is among the topics of the on-demand webinar "Claude in Microsoft Foundry: Tool Integrations in Practice."